A beekeeper who codes on weekends has a Python 3.12 script and a local Model Context Protocol (MCP) server that logs hive inspections. She wants Claude to call the server's functions without her writing adapters.

The Anthropic Python SDK includes client-side MCP helpers in its `mcp` extra, which needs Python 3.10 or later:

```bash
pip install "anthropic[mcp]"
```

They are imported from `anthropic.lib.tools.mcp`. `async_mcp_tool(tool, mcp_client)` wraps one MCP tool for `client.beta.messages.tool_runner()`, which runs tool calls automatically:

```python
from anthropic.lib.tools.mcp import async_mcp_tool

tools_result = await mcp_client.list_tools()
runner = client.beta.messages.tool_runner(
    model="claude-opus-5-6",
    max_tokens=1024,
    messages=[{"role": "user", "content": "Which hives need a check?"}],
    tools=[async_mcp_tool(tool, mcp_client) for tool in tools_result.tools],
)
final_message = await runner.until_done()
```

Here `client` is an `AsyncAnthropic` instance and `mcp_client` is an initialized MCP `ClientSession`. The module also offers `mcp_message(message)` for prompt messages, `mcp_resource_to_content(resource)` for a content block and `mcp_resource_to_file(resource)` for an uploadable file.